Captured emails, logged meetings and scored relationships are the three kinds of firm data that become available directly in a Claude conversation, according to one marketplace listing. That listing says this covers every such email, meeting and relationship from the user's firm, and it belongs to the Affinity plugin for Claude.